Nine numbered parts carry an AI impact assessment from description to decision when a team has no captured format of its own. The first five cover System description, Affected parties, Data inputs, Decision-making and oversight, and Accuracy and bias. Parts six to nine are Regulatory classification, AI policy consistency, Risks and mitigations, and Recommendation. An executive summary comes before them and a "Cite check" notice comes after. This layout is the default template of aia-generation, a skill in the ai-governance-legal plugin of the anthropics/claude-for-legal GitHub repository.